**I catch API errors and call `send()` with nothing, assuming the thread helper buffered my last message. Why does my input vanish?**

The Claude SDK helper for message threads (beta) doesn't buffer it. If a call fails before a response starts, for example with an API error, the helper drops the messages you passed to that call. Keep your own copy and pass the same messages again when you retry.

An empty `send()` (`Send()` in Go and C#, `send_message()` in Ruby) is meant for other cases: resuming a `pause_turn` response, or resending a turn whose stream ended partway through a response. This matters for async tools as well: if the failed call carried `tool_result` blocks, you need to send those again.